A project in the new projects experience that an earlier Claude Compliance API call removed may answer a later delete with a 403. Two responses can occur this way, so neither shows that the project survived. One carries `organization_compliance_restricted` in `error.details.error_code`. The other has no error code, and its message can begin `Your API key can delete this kind of`.